Month end has arrived, and an accountant for a chain of cafés must match the payments recorded in Cashfree against the company's books. He also owes the owner a short overview of the period.

The Cashfree connector for Claude, found on the Claude marketplace, includes four reporting tools:

- `generate_recon_report`
- `generate_summary_report`
- `get_report_status`
- `download_report`

Two of the names refer to generating a report, one a recon report and the other a summary report. The remaining two refer to checking a report's status and downloading it. These fit the accountant's job because the listing counts reconciliation reports among the merchant dashboard data that the connector makes accessible, and it names analyzing business performance as a task Claude can handle through it. He adds the connector with "Add to Claude" at claude.com/marketplace/plugins/cashfree and asks for the reports in natural conversation.